**Q: An app on another host needs to call my self-hosted Claude Managed Agents server, which runs from the Docker Compose stack. What do I edit?**

Set `CMA_PUBLISH_ADDRESS` in the `.env` file. By default, the Compose stack publishes port 8400, the server's API port, on the Docker host's loopback address, `127.0.0.1`, which is meant to keep other machines out. `CMA_PUBLISH_ADDRESS` publishes that port on a different address. The console webpage shares this port, so anyone who can reach the new address can load it, though acting in it requires a sign-in.

Run Docker Engine 28.3.3 or later. Under some earlier releases, machines on the host's local network can reach a port published on loopback, so the default would not keep the API local.